Handling a Zoom Contact Center behavior change after a release begins with finding out which SDK version production is actually running. The changelog and deprecation notes come next. The remaining step is in the code: optional fields and methods get adapter guards. These checks appear under the symptom "Behavior Changed After Release" in "Common Drift and Breaks", the troubleshooting guide in the Contact Center skill of the Zoom plugin for Claude.